**`client.beta.agents.update` in Claude Managed Agents**

`client.beta.agents.update(...)` is the Anthropic Python SDK method that changes an agent in Claude Managed Agents. An agent is the saved definition, such as model, system prompt and tools, that sessions run. Each update produces a new version of that agent. The method, which sits in the SDK's `beta` namespace, returns the updated agent object, and its `version` attribute holds the new version. Below, `client` is an `Anthropic()` client and `agent` is an agent object obtained earlier.

```python
updated = client.beta.agents.update(
    agent.id,
    version=agent.version,
    system="You navigate GitHub repositories. Be terse.",
)
print(f"updated to version {updated.version}")
```